**I have a helper tool called `wait` that pauses between polls. Can I give Anthropic's wait tool a different name so both fit in one Messages API request?**

No. The wait tool that async tools use is always named `wait`, so your custom tool is the one that has to change. When two entries in `tools` share a name, the Messages API rejects the request with a 400 `invalid_request_error` containing `Tool names must be unique`, before it calls Claude.

Give your helper a name of its own, such as `pause_polling`. Then go through `messages` and rename Claude's earlier calls to that tool so the history matches the new definition. The rule also covers two custom tools: each one in `tools` needs a distinct name.